**Q: Delete vs. archive for a Managed Agents session in Go. Two methods or one?**

Two, and both are under `client.Beta.Sessions` in the beta namespace of the Anthropic Go SDK. `Delete` sends DELETE /v1/sessions/{session_id} and returns `*anthropic.BetaManagedAgentsDeletedSession`. `Archive` sends POST /v1/sessions/{session_id}/archive and returns the regular session type, `*anthropic.BetaManagedAgentsSession`.

```go
// deleteBody is an anthropic.BetaSessionDeleteParams
deleted, err := client.Beta.Sessions.Delete(ctx, sessionID, deleteBody)

// archiveBody is an anthropic.BetaSessionArchiveParams
archived, err := client.Beta.Sessions.Archive(ctx, sessionID, archiveBody)
```

The session ID is the string argument after `ctx` in each call. The HTTP method, path, params type and result type all differ between them.